**Matching the gateway test to the agent's MCP entry**

An agent token, the short-lived JWT that names an agent, can reach an MCP gateway in two ways on self-hosted Claude Managed Agents. An MCP server entry with the `auth` field sends it in `Authorization`, while an entry with `agent_token_header` sends it in `Agent-Identity-Token`. The gateway test, `cma-server check-gateway`, exercises only one of these headers each time, and `Authorization` is the default. An operator who wants to see how the gateway treats `Agent-Identity-Token` adds the `-agent-token-header` flag to the command.